**`anthropic.lib.tools.agent_toolset` (Anthropic Python SDK)**

`anthropic.lib.tools.agent_toolset` holds the standard `agent_toolset_20260401` implementations (`bash`, `read`, `write`, `edit`, `glob` and `grep`) together with `AgentToolContext`, which covers the workdir and skills. Its beta function `beta_agent_toolset_20260401(env)` takes such a context and returns a plain `list[BetaAsyncFunctionTool]`. Ordinary list operations therefore extend or filter it.

```python
from anthropic.lib.tools import beta_async_tool
from anthropic.lib.tools.agent_toolset import beta_agent_toolset_20260401


@beta_async_tool
async def deploy(target: str) -> str:
    ...


# env is an AgentToolContext
tools = [*beta_agent_toolset_20260401(env), deploy]
tools = [t for t in beta_agent_toolset_20260401(env) if t.name != "bash"]
```